**Q: We run Sonnet 4.6 on Amazon Bedrock through the Python Agent SDK. Setting `display` in the thinking config seems to change nothing. Why?**

Claude Code doesn't pass that field in your setup. The `display` field of `ThinkingConfig` normally chooses whether thinking text is returned `"summarized"` or `"omitted"`:

```python
ClaudeAgentOptions(thinking={"type": "adaptive", "display": "omitted"})
```

On providers such as Amazon Bedrock and Google Cloud's Agent Platform, however, Claude Code leaves `display` out for earlier models it recognizes. Those are Opus 4.6, Sonnet 4.6, Haiku 4.5 and earlier models, and they use their default. Sonnet 4.6 on Bedrock falls in that group, so the value in your config isn't sent and the model's default applies.